Three symptoms in a Claude Platform workspace can share one cause. A new Claude Managed Agents session is refused, an existing session takes no further messages, and, in an organization with Legacy Zero Data Retention (ZDR), a new batch is turned away. All three follow from having Enterprise Frontier Safeguards (EFS) enabled, whether the workspace was created with it or had it switched on later.